A `confirm` callable for the browser toolset (beta, in Anthropic's Python and TypeScript SDKs) receives a `BetaConfirmContext` describing the browser call Claude is about to make. It returns `True` to run that call or `False` to refuse it; TypeScript uses `true` and `false`. The TypeScript version can be async and return `Promise<boolean>`.

```python
from anthropic.tools.browser import BetaConfirmContext

def confirm(context: BetaConfirmContext) -> bool:
    # Refuse javascript_exec, run everything else
    return context.member != "javascript_exec"
```